**I'm new to this, so bear with me. If I tell Claude Duet I need ink for the office printer, does it just go off and order it without checking back with me?**

No, it comes back to you first. With Link, Stripe's digital wallet, connected, Claude Duet finds the item you asked for and then asks you to approve the purchase. You give that approval for the amount in one of two places: the Link mobile app or app.link.com. Payment follows once you have approved the amount. Printer ink is in fact the example that the Claude changelog used on October 21, 2026, when it announced this beta feature for Pro, Max, and Ultra plans in the US, with a US payment method.